A freelance marketer handles photos, logos, layouts and short clips for three small clients, and she wonders whether the Adobe tools for all of those formats can be reached from Claude in one place.

The Claude marketplace lists a plugin called Adobe for Creativity. Its listing says that it "Brings together Adobe Creative Cloud tools for images, vectors, design, and video." Those four areas match her mix of work: photos are images, logos are often vectors, layouts are design, and clips are video.

The listing shows how to use it through plain requests. For a photo job she could ask, "Use portrait refinement to edit these headshots." For a video job she could ask, "Resize this video for YouTube shorts." The plugin's page is at claude.com/marketplace/plugins/adobe-for-creativity.